**Sending API output back without losing wire data (anthropic-sdk-ruby)**

To keep everything the API returned when feeding it into another request, contributors to the Anthropic Ruby SDK are told by CLAUDE.md to pass along either the model or a copy of its raw hash. A copy means calling `dup` first, because `to_h` hands back the model's live storage and edits would alter the model. Reconstructing the data field by field through typed readers is the mistake to avoid: any value that failed coercion, although still readable as `model[:key]`, makes the reader raise `ConversionError`.